**Once a Managed Agents session goes idle, its transcript gets cleaned up automatically, right?**

No. In Claude Managed Agents (beta), a session is a stateful resource, and its transcript persists until you delete it. Going idle does not remove it. Managed Agents is also not eligible for zero data retention (ZDR), with one exception: self-hosted Managed Agents under Legacy ZDR. Outside that case, don't treat Managed Agents as covered by ZDR. If you no longer want a session's transcript to exist, deleting it is a step you take yourself.